A front-end developer at a publishing house is designing a dashboard where editors can follow their asks for a larger Claude allowance. She plans a colored badge for each state an ask can be in, and she needs to know how many badges to draw.

Three are enough. The Claude API gives a spend limit increase request a status of type `SpendLimitIncreaseRequestStatus`, and that type takes one of three values:

```
SpendLimitIncreaseRequestStatus = "approved" or "denied" or "pending"
```

A `"pending"` request is the kind that the approve and deny endpoints act on, while `"approved"` and `"denied"` are the two outcomes. The value appears in the `status` field of the `IncreaseRequestApproveResponse` object, so her dashboard can map each of the three strings to its own badge.